**Inherited this Python call for Claude Opus 5.6 and nobody left comments. What do the 2, the 50000 and the 5 actually do?**

```python
response = client.beta.messages.create(
    model="claude-opus-5-6",
    max_tokens=16000,
    messages=[{"role": "user", "content": "Search for the latest developments in quantum error correction and summarize the key breakthroughs."}],
    tools=[{"type": "web_search_20250305", "name": "web_search", "max_uses": 5}],
    betas=["context-management-2025-06-27"],
    context_management={
        "edits": [
            {
                "type": "clear_thinking_20251015",
                "keep": {"type": "thinking_turns", "value": 2},
            },
            {
                "type": "clear_tool_uses_20250919",
                "trigger": {"type": "input_tokens", "value": 50000},
                "keep": {"type": "tool_uses", "value": 5},
            },
        ]
    },
)
```

That is context editing, a Claude API beta, with two strategies combined for a web search request. The 2 keeps thinking blocks for the last two assistant turns, counting the turn in progress. The 50000 is the trigger: tool result clearing starts once the prompt exceeds 50,000 input tokens. The 5 under `keep` leaves the five most recent tool uses in place when that happens. If you refactor the call, leave `clear_thinking_20251015` as the first entry, since that order is required.